The scope `flagged_messages:read` lets a Workload Identity Federation token call the Safety Cases API endpoint that reads a flagged message from any workspace in the organization. Three requirements apply to a federation rule with this scope:

1. An organization admin must create it in the Claude Console.
2. Its service account needs the `admin` organization role.
3. Only an organization admin can edit it or change its issuer's signing keys.